Whatever task he gives Claude Cowork, a high school teacher named Martin ends up repeating the same request: write at a ninth-grade reading level and put a short summary first. He wants to say it once and have it hold everywhere in Cowork.

Global instructions do this. They are the account-wide form of Cowork's standing instructions, and they apply to all Cowork sessions. Martin sets them in three steps:

1. Go to **Settings > Cowork** (claude.ai/settings/cowork).
2. Click **Edit** next to **Global instructions**.
3. Type the instructions and click **Save**.

Since they reach every session, they fit preferences he wants in all his Cowork work. Guidance meant for just one folder, such as a single course's materials, goes in a file named `CLAUDE.md` inside that folder.